**Created a Managed Agents session in Python. Where does the task go?**

Send it as an event. In Claude Managed Agents, events are the messages exchanged between your application and the agent, and the task is delivered as a `user.message` event after the session exists:

```python
prompt = "Analyze the e-commerce orders in /mnt/session/uploads/sales_data.csv."

client.beta.sessions.events.send(
    session.id,
    events=[
        {"type": "user.message", "content": [{"type": "text", "text": prompt}]},
    ],
)
```

Here `session` is the object returned by `client.beta.sessions.create`. The prompt goes in a `text` block inside the event's `content` list. Once that event is sent, the agent starts working immediately, and you can follow along by reading the session's event stream.